**Keeping an agent on approved websites**

Approved-sites-only browsing in Claude Managed Agents (beta header `managed-agents-2026-04-01`) is configured on the web tool itself. Write the approved hosts into a list on the tool's entry in the agent toolset's `configs`, and every host missing from it is out of reach. That list is `allowed_domains`. When the goal is narrower, such as shutting out one advertising host, name the unwanted hosts in `blocked_domains`. Both `web_search` and `web_fetch` accept either field, but each entry takes just one of the two.

```python
{
    "name": "web_fetch",
    "blocked_domains": ["ads.example.com"],
}
```